**Settings > Developer servers with macOS or Windows paths in Claude Desktop**

An MCP server that a user adds under **Settings > Developer** normally runs on the host in a Claude Desktop SSH remote session, but its command path can exclude it. When the host runs Linux or macOS, Claude Desktop leaves out any such server whose command is a path under a macOS or Windows folder. Examples of those folders are `/Applications/` and `C:\`.